Four kinds of task call for one particular skill in Anthropic's Data Analyst plugin: making a chart, deciding which chart type suits a dataset, producing figures of publication quality, and applying design principles such as accessibility and color theory. The skill meant for them is data-visualization, found in the `data` plugin of the GitHub repository anthropics/knowledge-work-plugins. Its SKILL.md frontmatter, the header metadata of the file, sets `user-invocable: false`.